**An organization can stop file sending to connectors**

Organizations are able to block Claude Code from sending files to claude.ai connectors through a policy. While that policy applies, a file that Claude Code tries to pass to a connector is not sent. You can recognize the block by either of two messages: `Your organization's settings don't allow sending files to connectors` or `No file was sent: an organization policy doesn't allow sending files to claude.ai connectors`.